**What takes 72 hours and what is immediate**

In a Claude for Outlook deployment, only the add-in rollout can take up to 72 hours. The approval that removes further Microsoft prompts for all users in the organization works right away, as soon as the administrator accepts it. That approval is Microsoft Graph admin consent, and the screen that requests it names `Mail.ReadWrite`, `Calendars.Read`, `User.Read`, and `offline_access`.